**Forcing auto memory off, or on**

*My settings have `autoMemoryEnabled: false`. I assume that's final and auto memory can't come back unless I edit it?*

That setting can be overridden. The Claude Code environment variable `CLAUDE_CODE_DISABLE_AUTO_MEMORY` works in both directions. With the value `0`, it forces auto memory on even when `autoMemoryEnabled: false` would otherwise disable it:

```bash
export CLAUDE_CODE_DISABLE_AUTO_MEMORY=0
claude
```

With the value `1`, it disables auto memory. While auto memory is disabled, Claude does not create auto memory files and does not load existing ones. Because the export applies only to that terminal session, you can change the behavior for one terminal without touching your settings file.